# Pre-launch checklist: Claude API errors that a traffic jump can expose

Before opening a Claude API product to many more users, confirm each item.

- [ ] **Growth is gradual.** A 429 `rate_limit_error` doesn't require exceeding a rate limit. Ramp limits can return one after a sharp rise in usage even when the organization is under its rate limits. The status's other causes are a rate limit itself, the usage tier's monthly spend cap, and a spend limit on the Claude Code workspace.

- [ ] **Your own spend limits fit the forecast.** Reaching a limit that you set on the organization or a workspace produces a 400, so alerts that watch only for 429 will miss it. Claude Code workspace limits differ and can return a 429.

- [ ] **Payment details are current.** Trouble with billing or payment information returns 402 `billing_error`. Review the details in the Claude Console, or in AWS Marketplace if you use Claude Platform on AWS.

- [ ] **Schema variety is under control.** Structured outputs rely on JSON output schemas that the API compiles, and each organization has a share of the compile time. Using it up gives a 429 with the error code `schema_compilation_rate_limit_exceeded`. Sending fewer different schemas is one answer, and retrying later is the other.

- [ ] **The app handles 529.** An `overloaded_error` signals that the API is temporarily overloaded, which can result from heavy traffic across all users and not only yours. The same status can mean that your JSON output schema can't be compiled at the moment, in which case you retry later.